**Q:** I thought server-side fallback was a Claude Fable 5 thing only. Can Sonnet or Opus requests use it?

**A:** Yes, several can. Server-side fallback, the beta feature in which the API retries a refused request on another model, supports ten models on the Messages API:

- Claude Fable 5.2, Claude Fable 5.1, and Claude Fable 5
- Claude Mythos 5.2 and Claude Mythos 5.1
- Claude Opus 5.6, Claude Opus 5.5, and Claude Opus 5
- Claude Sonnet 5.6 and Claude Sonnet 5.5

The list applies to the Claude API and to Claude Models on Google Cloud (Anthropic managed). The models you name inside `fallbacks` have their own rule: each must be one of the requested model's permitted fallback models. When your model isn't listed, use client-side fallback.